**Setting up a Claude Code self-hosted runner without the Owner role**

*Q: I run our infrastructure, but I'm not an Owner in our claude.ai organization. Am I locked out of setting up a self-hosted environment for Claude Code?*

You can still do the host side. In a Claude Code self-hosted environment (public beta on Team and Enterprise plans), the runner is the process that executes cloud sessions on your infrastructure, and the runner and terminal setup steps need no claude.ai role.

Ask someone who holds the Owner role to create the environment and hand you its secret. You then start the runner from a terminal on the host. Where a setup step checks status in the admin UI, read the runner's own log lines instead, because they give the same signal.